Nested Pydantic models in Python and `z.object()` in TypeScript are the right field types for a sub-object with known keys in Claude structured outputs. They replace `dict` and `z.record()`, which list no keys. The Python SDK sends a `dict` field, and the TypeScript SDK sends a `z.record()` field, as an object with empty `properties`. Claude can return only `{}` for such an object.